**Can my Ruby middleware add `x-api-key` unconditionally?**

*I'm writing middleware so our gateway still gets `x-api-key`. Any reason not to stamp the key on every single request?*

Yes: some requests arrive without the key and should be left alone. The Anthropic Ruby SDK for Claude API version `2026-10-21` sends the key as a bearer token and drops it on a redirect to another origin. Check first, then move it:

```ruby
send_x_api_key = lambda do |req, nxt|
  next nxt.call(req) unless req.headers["authorization"] == "Bearer #{api_key}"
  nxt.call(req.with(headers: {**req.headers.except("authorization"), "x-api-key" => api_key}))
end

client = Anthropic::Client.new(api_key: api_key, middleware: send_x_api_key)
```

The opening line passes through any request that doesn't carry the key, such as a redirected one. `Anthropic::AWSClient` has no `middleware:` argument, so there you pass `request_options: {middleware: send_x_api_key}` with each request.